**When I save files that Claude generated, my plan is to reuse whatever name each file already has as the local filename. Seems simplest. Fine in Ruby?**

Change that part of the plan. When you save a download from the Claude Files API, choose the local path yourself and don't use the file's own name. In the Anthropic Ruby SDK, the destination is just the first argument to `File.binwrite`, so setting it is up to your code:

```ruby
path = "summary_output.txt"
File.binwrite(path, client.files.download(file_id).read)
```

In this example `path` is a value the application decided on, and `file_id` identifies the generated file. The `client.files.download` method belongs to the non-beta `client.files` interface, which requires SDK 1.64.0 or later and no beta header.